An analyst who needs a full landscape report on an industry, whether to answer a client request, initiate on a sector, write a thematic research piece or build internal knowledge, has a matching tool in Anthropic's anthropics/financial-services repository on GitHub. Such a report has to address key players, thematic trends, market dynamics and competitive positioning. The skill written to produce it is named sector-overview, and it ships inside the market-researcher agent plugin.